The `examples/` programs in a language's own Anthropic SDK repository are the reference to use for exact syntax in that language. Translating an example from a different SDK is the approach to avoid. The SDKs spell the same namespace differently, as the beta agents namespace shows:

```
Python: client.beta.agents
Java:   client.beta().agents()
Go:     client.Beta.Agents
PHP:    $client->beta->agents
```

A Go developer should therefore read the examples in `anthropics/anthropic-sdk-go`.